**Claude Mythos Preview as the sole gap between two advisor lists**

Claude Mythos Preview separates two otherwise identical lists. For the advisor tool on the Messages API (beta), where an executor model consults a higher-intelligence advisor model, the Claude API includes Claude Mythos Preview and Claude Models on Google Cloud (Anthropic managed) leaves it out. Every other model on the Claude API's list, across the Fable, Mythos, Opus, Sonnet and Haiku families, is also on the Google Cloud list.